**Our dependency policy auto-merges any minor bump from libraries that claim SemVer. Is the `anthropic` Python package safe under that rule?**

Mostly, with a caveat your policy should account for. The Anthropic Python SDK generally follows Semantic Versioning (SemVer) 2.0.0, the convention under which breaking changes belong in major releases. However, it can put three kinds of backward-incompatible change into a minor version:

1. Changes limited to static types, with runtime behavior left intact.
2. Changes to internals that are technically public but were never intended or documented for outside use.
3. Changes not expected to affect the vast majority of users in practice.

A minor release of `anthropic` is therefore not a guarantee of full compatibility. Run your tests and type checks before the merge goes through.